It is late on a Thursday, and a junior associate owes a partner the statement of facts for a motion. The partner has returned earlier drafts with the same notes: this doesn't sound like our firm, this sentence has no citation, and this point has nothing to do with our story of the case.

The brief-section-drafter in the Litigation Legal plugin, from the Claude marketplace, is aimed at those three complaints. It drafts a brief section in house style and keeps it consistent with the case theory, the account of the dispute that the brief is arguing. Its listing sets the standard as "every fact cited, every case checked, every argument tied to the theory." It is meant for requests worded like "draft the [section]", so the associate could ask it to draft the statement of facts.